**Q: My export job pages through the Claude analytics usage endpoint and sometimes dies halfway with a 410. Should I retry the same cursor?**

No, start again from the first page. On `GET /v1/organizations/analytics/usage` (beta), a cursor can expire after the underlying data refreshes, and the request then returns HTTP 410.

Normal paging works like this: while `has_more` is true, pass the response's `next_page` value as the `page` parameter and keep every other parameter unchanged. The cursor is opaque, so send it as received. `next_page` is null when `has_more` is false. Here `$NEXT_PAGE` holds the previous response's `next_page`:

```bash
curl -G https://api.anthropic.com/v1/organizations/analytics/usage \
    -H 'anthropic-version: 2026-10-21' \
    -H 'anthropic-beta: analytics-usage-cost-2026-08-24' \
    -H "Authorization: Bearer $ANTHROPIC_API_KEY" \
    -d 'starting_at=2026-09-01T00:00:00Z' \
    -d 'group_by[]=model' \
    -d "page=$NEXT_PAGE"
```